If an SSH connection stalls or a tmux control-mode pane is paused, the terminal stops reading output, and Claude Code can freeze in the middle of a session. Sending output through a second, non-blocking file descriptor prevents that freeze. From v2.1.261, the value `1` in `CLAUDE_CODE_NONBLOCKING_STDOUT` turns this on. Two conditions limit it: the platform must be macOS, Linux, or WSL, and stdout must be a terminal.

```json
{
  "env": {
    "CLAUDE_CODE_NONBLOCKING_STDOUT": "1"
  }
}
```